**Authentication for Archive Service Account**

The Claude API's Archive Service Account endpoint, `POST /v1/organizations/service_accounts/{service_account_id}/archive`, requires an OAuth access token with the `org:admin` scope. Such a token has two possible origins. One is a workload identity federation rule, and the other is this login command:

```bash
ant auth login --scope org:admin
```

Admin API keys are not accepted by this endpoint, so they cannot be used to archive a service account (a named non-human identity in an organization).